`inferenceCredentialHelper` is a string MDM key that names a helper script for Claude Desktop, and `inferenceCredentialHelperTtlSec` is an integer holding that script's TTL (time to live). Two more integers define a token cap: `inferenceMaxTokensPerWindow` is the maximum tokens per window, and `inferenceTokenWindowHours` is the token cap window. The baseline managed configuration listed under Claude Desktop v1.3036.0 (2026-04-16) included all four keys.